Before wiring up his error tracker, Leon wants to prove from a terminal that a production alert can start his saved Claude Code job and hand it the alert's wording.

His job is a Claude Code routine, and one `curl` command to the experimental routine fire endpoint starts a run of it. He puts the routine's identifier in `ROUTINE_ID` and the per-routine token from the Claude Code web UI in `ROUTINE_TOKEN`:

```bash
curl -X POST https://api.anthropic.com/v1/claude_code/routines/$ROUTINE_ID/fire \
  -H "Authorization: Bearer $ROUTINE_TOKEN" \
  -H "anthropic-version: 2026-10-21" \
  -H "Content-Type: application/json" \
  -d '{"text": "Sentry alert SEN-4521 fired in prod. Stack trace attached."}'
```

The `Authorization` header carries the token, `anthropic-version` names the API version, and `Content-Type` is there because a body is sent. The `text` value reaches the routine alongside its saved prompt, and the response contains the new session's ID and URL.